To know whose inbox to check after a workspace's encryption key is switched off, first ask which platform the organization runs on. With Claude Models on Google Cloud (Anthropic managed) or Claude Platform on AWS, look to the person who completed the organization's setup. On Claude Platform otherwise, look to the members able to manage encryption keys. Anthropic usually sends this email when a customer-managed key (CMEK), a key held in the customer's own key management service, is revoked or disabled.